`~/.claude/uploads/` stores message attachments when a Claude Desktop SSH session runs Claude Code on a Linux or macOS remote machine. `~/.claude/` and `~/.claude.json` hold Claude Code's data, such as session transcripts. All three paths are in the home directory of the user that Desktop logs in as. They aren't the only places that receive files: Claude Code and the programs that it starts can write elsewhere, for example to `~/.ccd/t/` for temporary files.